A game studio wrote a small in-house receiver for the traces of its Claude-powered dialogue tool. The access log shows an odd pattern: a request rejected with `415`, an immediate second request that succeeds, a quiet day, and then the same pair again.

This is how the Claude API handles compression when it delivers OpenTelemetry spans to a destination, meaning a configured OTLP endpoint. Requests are compressed with gzip and marked with this header:

```
Content-Encoding: gzip
```

When an endpoint responds to a compressed request with `400`, `406`, `415` or `422`, the API immediately sends those same spans again, uncompressed. It then usually skips compression for that destination for about a day, which accounts for the quiet stretch. The resend counts toward the delivery's 10-second total timeout. Teaching the receiver to decode gzip bodies removes the rejected first attempt.